How can an agent built with Claude Managed Agents use tools from a server that runs only on an internal network? The same question comes up for Messages API requests that need an internal Model Context Protocol (MCP) server. Claude Platform answers both by connecting the workspace to those private servers. The feature that makes this connection is the MCP tunnel, currently in research preview on the Claude API.